Today's dollar spend on Claude has just one API origin. The Admin API's legacy `cost_report` can't provide it, being a daily report that ends at the previous UTC midnight; it also omits Priority Tier costs, in contrast to `usage_report/messages`. Same-day cost is read from `GET /v1/organizations/analytics/cost` in the beta Usage and Cost Analytics API, and it extends only as far as the `data_refreshed_at` value in the response.